**An MCP server on the wrong transport**

A search server inside the company network might require OAuth and fit the limits for MCP servers, yet still be unsuitable for a Claude Enterprise MCP tunnel because of how it communicates. OAuth and the limits cover two of the requirements for tunneled servers. The third is the transport, which must be Streamable HTTP.